In-house lawyers who want NDA triage or contract review in Claude do not have to write those workflows from scratch. Both already exist as skills (instructions that teach Claude one task) in the Legal plugin, which also targets compliance workflows. Add the plugin first; its skills are then available in any chat by entering a slash followed by the skill name, for example `/triage-nda`. A team whose process differs can customize the plugin to match.